A successful prompt cache hit has a recognizable signature when cache diagnostics is in use on the Claude Messages API. Suppose a turn sent the earlier response's actual `id` in `diagnostics.previous_message_id`. If caching worked as intended, many input tokens come from the cache and the comparison finds no divergence to report. The response then shows a high `usage.cache_read_input_tokens` next to a `diagnostics` field equal to `null`.